The `Agent(fork)` deny rule stops Claude from starting forks in a Claude Agent SDK application. A fork is a subagent that copies the conversation so far. The rule goes in the disallowed tools option and covers only the fork subagent type, so every other subagent still runs.

Python:

```python
options = ClaudeAgentOptions(
    disallowed_tools=["Agent(fork)"],
)
```

TypeScript:

```typescript
const options = {
  disallowedTools: ["Agent(fork)"]
};
```